A retail analytics startup uploads large shelf photos to Claude and asks for a box around each price tag. Drawn on the original photo, every box lands too far up and to the left, and each one is too small.

Claude's coordinates are pixel positions in the image it actually processes. That is the uploaded picture after Claude resizes it to fit the model's native resolution, which may be smaller than the file the startup holds.

Two fixes make the numbers directly usable with the Claude API. The first is to resize the photo before uploading, to the size Claude would choose, so that the returned coordinates map one-to-one onto the image in hand. The second is to rescale the returned coordinates back to the original dimensions. When rescaling, the startup uses the resized width and height, not the dimensions after Claude pads the image to multiples of 28 pixels.